Late on a Friday, a contractor building a small command-line tool sees his call to join a Zoom video session return without complaint. Then nothing happens: no success notice, no error, just a program that sits there.

The Zoom plugin's video-sdk/windows skill names this as the #1 issue that makes session joins hang with no callbacks, and the cause is a missing Windows message pump, the loop that pulls Windows messages and dispatches them. The Zoom Video SDK for Windows delivers callbacks such as `onSessionJoin()` and `onError()` through Windows messages. If the application never processes those messages, `joinSession()` appears to succeed but the callbacks never fire, including the one that would have reported an error.

The skill states that all Windows applications using the SDK must process Windows messages, so the contractor's tool needs a pump in its main loop.